After a season of questions about soil and frost dates, a garden-planning app asks Claude to condense the conversation. The developer copies the summary text into a new message beginning "Earlier we discussed:" and adds it beneath the old turns.

On-demand compaction, a Claude API beta (header `compact-2026-09-04`), expects a replacement. The compaction request returns one assistant message holding a `compaction` block, made of a readable `content` summary and a `signature`. That message stands in for all the messages the request contained, and the block goes back to the API exactly as it arrived, signature included. In Python:

```python
summary = client.beta.messages.create(
    model="claude-opus-5-6",
    max_tokens=16000,
    betas=["compact-2026-09-04"],
    messages=history,
    compaction={"type": "summarize"},
)
if summary.stop_reason == "compaction":
    history = [{"role": "assistant", "content": summary.content}]
history.append({"role": "user", "content": "When should I sow the peas?"})
```

On the next call, the API places the summary where the block sits. The pea question, like every message following the block, reaches Claude unmodified.